**Q: The reranking example in the Claude Cookbook comes after the BM25 hybrid part, so it reranks the hybrid results, right?**

No. In the Claude Cookbook guide "Enhancing RAG with contextual retrieval" (September 13, 2024), the reranking example builds on contextual embeddings alone, meaning chunks that had context added before embedding. It does not use the full contextual BM25 hybrid search, a choice that keeps the pipeline simpler. The Python code takes its candidates straight from the vector database `db`, with no Elasticsearch call:

```python
semantic_results = db.search(query, k=k * 10)
```

This matters when comparing numbers. The baseline for the guide's expected reranking gain is 92.34% Pass@10 (correct chunk in the top 10 results) from contextual embeddings alone, not the hybrid search score.